**Does anyone outside Anthropic get to see data from Anthropic Interviewer?**

Possibly. Anthropic Interviewer is a research survey tool on consumer products such as Claude Free, Pro, and Max, and for sessions completed on or after September 29, 2026, Anthropic may share Study Participation Data with select third parties. External researchers and journalists are two examples. Study Participation Data is the collective term for your interview responses, associated survey or study metadata, associated account data, and participation metadata such as timestamps and session identifiers. The purpose of the sharing is to support open research and to inform public understanding. Where applicable, it is consistent with the choices you make during your session.